**My Claude Code session was only about one repo. Is there anything in a shared link that comes from outside that codebase?**

There can be. When you share a Claude Code cloud session or Remote Control session, recipients see the results of Claude's tool calls, and some of those reach beyond the session's own code. Three kinds are worth looking for:

- **GitHub searches:** the results of searches Claude ran can include private repositories that the recipient has no way to open.
- **Connector results:** whatever a connector returned is visible, such as emails, documents and Slack messages.
- **Web content:** pages that Claude read and screenshots that it took appear as well.

For example, if Claude pulled a Slack thread through a connector to understand a bug, everyone who can open the link can read what the connector returned.